A freelance developer named Tunde has one afternoon to confirm that events from a client's Zoom chat actually reach his server. He does not need polished replies yet, only proof that the messages arrive.

For this goal, the Team Chat sample comparison in the partner-built Zoom plugin for Claude (in Anthropic's knowledge-work-plugins repository) points to the minimal webhook bot, a simple receiver for incoming events. It names this shape as best when "You want to validate event flow quickly." The listed strengths are the fastest setup and easy review of signature verification, the check applied to incoming webhook requests.

The comparison also gives a watch-out: "Usually in-memory state only." Tunde can use the minimal webhook bot to test event flow, but if his client's bot later has to store data in a file or a database, he should not assume that this kind of sample covers it.